**Q: If I hit `x` by accident on a running `/ultrareview` in Claude Code's task list, I get a chance to back out, don't I?**

Yes, as of Claude Code 2.1.281. That release changed the background tasks list, which opens with `/tasks`, so that pressing `x` on a running `/ultrareview` asks for confirmation before stopping the review. A stray keypress on that row brings up a question instead of ending the review straight away. The 2.1.281 changelog describes this confirmation specifically for a running `/ultrareview` in `/tasks`.